While reviewing a colleague's email assistant, Marguerite noticed that script files are imported with a question mark and a long number attached to the path. She marked it as a possible typo.

The code matches the Actions Specification (v2) of the email-agent demo in the anthropics/claude-agent-sdk-demos repository. There, the TypeScript `ActionsManager` class loads each action template (a file that exports a `config` and a `handler` for a one-click operation) in its private `loadTemplate()` method:

```typescript
const filePath = join(this.actionsDir, filename);
const module = await import(`${filePath}?t=${Date.now()}`);
```

The load is a dynamic `import()`, and the `?t=` query string carries the current timestamp from `Date.now()`, so the import path reflects the moment of loading. `loadAllTemplates()` calls `loadTemplate()` for every eligible file, including during the reloads that `watchTemplates()` triggers when a template file changes. Marguerite can leave the line as it is.